Growing complexity in a customer support chatbot built on Claude can eventually justify a more elaborate application architecture. Before committing to extra layers, a developer can ask two questions. Have the prompts been optimized as far as they can go? Would more tools in the prompt, prompt chains among them, deliver the missing functionality? Those questions correspond to prompt engineering and additional tools, the less exhaustive options that are suggested ahead of architectural additions.